**Can I shut Claude off for a whole Slack workspace but keep it alive in one channel?**

Yes. In Claude Tag admin settings, turning off **Enable Claude Tag in this workspace** turns Claude off in that workspace's channels, except for a channel whose own enable switch is on. So switch the workspace off and turn on **Enable Claude Tag in this channel** for the one you want to keep. The channel switch also works the other way: when it is off, Claude is off in that channel.

Each switch is at the top of the **General** tab on the workspace's or channel's page. They're available on the Enterprise plan, and on the Team plan only when the Slack configuration can't be expressed as one on-or-off choice.